By habit, a developer at a fitness app company protects every private key with a passphrase. She is now issuing the server certificate for the connection between Claude and the class-scheduling backend, and has generated a 2,048-bit RSA key in her usual way.

The key size is fine, but the passphrase has to go. When an organization issues the server certificate for an MCP tunnel in Claude Enterprise, its key must be RSA of 2,048 bits or larger, or ECDSA on the named curve P-256, P-384, or P-521. In either case, the key must have no passphrase.

Her RSA key sits exactly at the minimum and qualifies. She should supply it without a passphrase as the PEM-encoded `tls.key` file, next to `tls.crt`. If she prefers an elliptic curve key, any of those three named curves meets the server certificate requirement.